Two kinds of review come before drafting a clinical trial protocol with Claude's sample skill for that task. Users go through the skill's README.md file ahead of first use, and they examine the whole skill carefully, editing it to match their own or their organization's workflows, ahead of the upload. These steps apply because the Clinical Trial Protocol Draft Generation skill is provided as a base to adapt for each user's use cases.